# Worked example: three HTTP 403 tickets for a Claude Tag admin

An admin with full Claude Tag management permission, which (like the organization Owner role) allows changes on the **Federated agent access** page, handles three reports quoted from Slack threads.

**Ticket 1.** Claude reported "request blocked: this credential's audience isn't registered as a gateway for this organization". The admin opens the **Gateways** table and finds that a colleague removed the gateway, while its connection still sits in a bundle. No token can be issued to Claude for an address that isn't registered. The team still uses the gateway, so the admin clicks **Connect a gateway** and registers the same address. Had the gateway been retired, deleting the connection from its bundle would have been the right step.

**Ticket 2.** A batch call to a Google API came back with "request blocked: this credential has restrict_credential_minting set, so Google's credential-minting endpoints are refused". The Google Cloud identity had been connected with **Block requests that mint new credentials** selected. The admin confirms that the work is needed, that it doesn't create or read credentials, and that it doesn't alter who has access. With those conditions met, the requester asks Claude to send separate calls in place of the batch. Switching from gRPC to REST is another example of a form the block allows.

**Ticket 3.** A counterpart at a different organization forwards "request blocked: Google (gcp) credentials aren't enabled for this organization". Their bundle contains a connected Google Cloud identity, but Google Cloud federation is switched off for their organization. The admin advises them to get in touch with their Anthropic account team.